**Can I open a Claude Managed Agents session in Go with just my agent, and sort out the environment afterwards?**

The minimal session call refers to both, so create the agent (`client.Beta.Agents.New`) and the environment (`client.Beta.Environments.New`) first. Then start the session with their IDs:

```go
session, err := client.Beta.Sessions.New(ctx, anthropic.BetaSessionNewParams{
    Agent: anthropic.BetaSessionNewParamsAgentUnion{
        OfBetaManagedAgentsAgent: &anthropic.BetaManagedAgentsAgentParams{
            ID:      agent.ID,
            Version: anthropic.Int(agent.Version),
        },
    },
    EnvironmentID: environment.ID,
    Title:         anthropic.String("Quickstart session"),
    AsyncTools: anthropic.BetaManagedAgentsSessionAsyncToolsParamsUnion{
        OfEnabled: &anthropic.BetaManagedAgentsSessionAsyncToolsEnabledParams{},
    },
})
```

Here `agent` and `environment` are the values those earlier create calls returned. The `Agent` union names a specific agent version, `Title` labels the session, and `AsyncTools` enables async tools. On Go SDK 2.16.0 and earlier, write `OfBetaManagedAgentsAgents` in place of `OfBetaManagedAgentsAgent`.